**Asking about revenue in plain words**

A board meeting is a week away, and Tomás, chief of staff at a payroll-software firm, needs to understand how revenue and customer loss have moved lately. He isn't an analyst and would rather type his questions as ordinary sentences.

ChartMogul's listing in the Claude marketplace addresses this. It says ChartMogul's MCP server, the connection that gives an AI assistant access to ChartMogul data, lets users analyze that data using natural language. The listing names eight areas: MRR, ARR, churn, retention, cohorts, subscriptions, revenue trends and customer activity. With the plugin added to Claude, Tomás can phrase a request such as "How have MRR and churn trended this year?" or "What does retention look like by cohort?", and both fall within the areas ChartMogul lists.